**Values in `claude_science_network_allowlist_changed`**

In the Compliance API's `claude_science_network_allowlist_changed` update, part of a `ClaudeOrganizationSettingsUpdated` activity, `current_value` and `previous_value` each hold the organization's complete saved network allowlist for the standalone Claude Science desktop app. The array covers built-in and custom domains alike. Every item is a lowercase hostname, which may carry a `*.` prefix. With placeholder hostnames, an entry reads:

```json
{
  "type": "claude_science_network_allowlist_changed",
  "current_value": ["data.example.com", "*.example.org"],
  "previous_value": ["data.example.com"]
}
```